Amending a published commit is hard to reverse, and so are `git push --force` and `git reset --hard`. Dropping a database table is destructive, as are `rm -rf` and deleting files or branches. Sending a message is visible to other people, like pushing code, commenting on PRs or issues, and modifying shared infrastructure. These three groups are the examples of actions warranting user confirmation in the sample prompt that Anthropic offers for balancing autonomy and safety with Claude Opus 4.6.